A Python or Rust developer verifying that Enterprise Frontier Safeguards (EFS) is over for a customer on Claude Platform looks for `None`. In Ruby the expected result is `nil`, in Java `Optional.empty()`, and otherwise `null`. The check is made by retrieving the customer's user profile once the eligibility mark has been removed, and the change usually shows within seconds. An approval of the customer's own application by Anthropic can leave a value in place. The field to inspect is `programs.efs`, spelled `Programs.Efs` in C# and Go.